The Dropbox plugin's listing in the Claude plugin marketplace offers five sample requests in plain language. They are "Find the Q4 planning deck in Dropbox.", "Summarize this Dropbox file and tell me when it was last modified.", "Create a shared link for the Launch folder.", "Create a Dropbox file request for vendor invoices.", and "Review duplicate exports in this folder and ask before deleting anything." Each is meant to be typed to Claude after the plugin is installed and connected.